Owen keeps the books for a family-run landscaping company. He had added several things to Claude, and when he sees that the layout has been reorganized, his first thought is that he will lose an afternoon setting them all up again during a busy month.

According to Anthropic's Claude changelog, he doesn't have to. When the Skills, Connectors, and Plugins tabs were replaced by the single Plugins page, existing installations carried over. The changelog's words are: "What you've already installed stays installed." The change moved plugins, skills, and connectors onto one page without removing what a user already had. Owen can check by selecting Plugins in Claude's sidebar, where Customize used to be. His own plugins come first on the page, and the quick filters narrow the list to skills or connectors.